# Automatic installation of plugin dependencies in Claude Code

A Claude Code plugin can declare other plugins as dependencies. A declared dependency is *missing* when it isn't installed, and the plugin that declares it is the *dependent* plugin. The first `claude plugin install` of the dependent plugin is one occasion on which Claude Code installs what is missing, and five other operations do the same.

1. Running `/reload-plugins` in a session.
2. An auto-update of the marketplace that the dependent plugin belongs to.
3. Running `claude plugin install` again on the dependent plugin.
4. Running `claude plugin marketplace add`.
5. Updating the dependent plugin, either with `claude plugin update` or with **Update now** in `/plugin`.

The fifth operation carries two conditions. It installs a missing dependency only on Claude Code v2.1.319 or later, and it doesn't do so when non-essential traffic is turned off.

## Dependencies that are never installed automatically

Two kinds of dependency fall outside all of these operations. The first is a dependency whose plugin source in `marketplace.json` is of type `command`, which Claude Code never installs itself. The second is a dependency whose marketplace entry sets a `headersHelper`, because Claude Code never runs a dependency's `headersHelper`. In both cases the user installs the dependency first and the dependent plugin afterward.

These limits hold for every item in the list. If `deploy-kit` depends on a `command`-source plugin, reloading plugins, reinstalling `deploy-kit`, or updating it on v2.1.319 all leave that dependency uninstalled.